**Wouldn't the AI customer service pilot in Anthropic's retail guide replace our existing support channels and need to touch pricing and transactions?**

Neither is part of the design. Anthropic's Enterprise AI Transformation Guide for Retail says this pilot builds operational confidence because it handles informational queries without touching transactions, inventory or pricing systems. Customers also choose to engage with the virtual assistant rather than having their channels replaced.

According to the guide, customer service teams see lower call volume for routine inquiries while offering 24/7 availability and instant responses. Representatives can then focus on complex, high-value interactions. The guide also says the systems scale during Black Friday and holiday peaks without adding temporary headcount.